**`client.messages.count_tokens` in the Python SDK**

`client.messages.count_tokens` measures how many input tokens a Claude API request contains. It takes the model, system prompt, tools and messages, and the result's `.input_tokens` attribute holds the count. Calling it before and after each trimming step shows how much that step removed from the prompt prefix. It rejects server tools such as the tool search tool. Here `MODEL`, `SYSTEM_PROMPT` and `TOOLS` hold your model string, system prompt and tool list:

```python
import anthropic

client = anthropic.Anthropic()
count = client.messages.count_tokens(
    model=MODEL,
    system=SYSTEM_PROMPT,
    tools=TOOLS,
    messages=[{"role": "user", "content": "Summarize claim CLM-001."}],
)
print(count.input_tokens)
```